A user profile ID is the `uprof_` identifier sent with a Claude request to attribute it to an end customer. On Amazon Bedrock and Vertex AI, getting a successful response to such a request doesn't confirm that the ID matches an existing profile. Success there is no test of the ID, so send the exact value that `POST /v1/user_profiles` returned and that you stored on your customer record.